**Why a connector shows on a personal account but not at work**

Devon asks Claude about his schedule at home on the Free plan. At the architecture firm where he works, his Claude account is on a Team plan, and Google Calendar is nowhere in his connector list. He assumes that the firm's plan doesn't include it.

The plan isn't the cause. The Google Calendar connector, which lets Claude answer questions about meetings and add, change, or delete events, is available on every Claude plan: Free, Pro, Max, Ultra, Team, and Enterprise. Team and Enterprise plans have an extra step, though. Google Calendar doesn't appear in a user's connector list until an Owner or Primary Owner enables it for the organization. Devon needs to ask one of those people at his firm to enable it, and then he can connect his Google account.